A pharmacy wholesaler's order desk has validation rules for purchase forms that could be handed to `claude-opus-5-6` either as a written rule sheet or as a Python program. The developer assumes both take similar room in the conversation, since the files are about the same length.

Inside an Agent Skill (a folder holding `SKILL.md` and optional bundled files), the two behave differently. Neither costs tokens until accessed. A reference file such as `REFERENCE.md` loads into the context window when Claude reads it, so its contents consume tokens. A script such as `validate.py` is run through bash, and only its output enters context; the code itself never does.

When Claude needs to see the facts themselves, bundle a reference file. When only the result of a check matters, bundle a script and mention it in `SKILL.md`. Messages API use requires the code execution tool.